# Decision guide: which Anthropic hosts does Claude Code need with a provider or gateway?

Routing Claude Code through a cloud provider or gateway removes some Anthropic hosts from the allowlist, but several features still call Anthropic. These questions sort out which ones apply.

**Where do model requests go?** With Amazon Bedrock, Google Cloud's Agent Platform, Microsoft Foundry, or a signed-in Claude apps gateway session, the provider or gateway handles model traffic and authentication. Those requests no longer go to `api.anthropic.com`, `claude.ai`, or `platform.claude.com`.

**Was the provider or gateway set in the Enterprise Admin Console?** If it was, allowing the provider or gateway is not sufficient. Developers signing in to your organization need certain Anthropic hosts as well.

**Will Claude use the WebFetch tool?** Its domain safety check calls `api.anthropic.com` even on those providers and in Claude apps gateway sessions. Either allow the host or put `skipWebFetchPreflight: true` in settings, which stops that call.

**Do developers use fast mode behind an LLM gateway configured through `ANTHROPIC_BASE_URL`?** Then leave `api.anthropic.com` open on the proxy. The availability check for fast mode bypasses the gateway entirely: whenever Claude Code sends it, the destination is `api.anthropic.com`, reached through any HTTP proxy you have configured.

**Should Claude Code be able to look up its own documentation?** The built-in claude-code-guide agent and pre-approved WebFetch requests read from `code.claude.com`. Allow it to keep those lookups working. The cost of blocking it is limited to documentation lookups.